A document-translation tool keeps one Claude API client and makes a copy for admin jobs that authenticate with a token. Its TypeScript helper blanks the key with `apiKey: null` each time, and the developer wonders whether that step is still needed.

In the TypeScript SDK v1, a credential passed to `withOptions` replaces the copied client's credential, so the `null` can go:

```typescript
const adminClient = client.withOptions({ authToken });
```

The tool's Python worker behaves alike under the Python SDK v2. A credential given to `copy()` or `with_options()` replaces the client's own, whichever kind either one is:

```python
admin_client = client.with_options(auth_token=token)
```

In Python, a base URL and headers that came from the old credential's config or profile leave with it, and the new credential's are used. A base URL that the developer passed explicitly stays in place.